Some language migrations leave nothing of the original behind: each file has to be moved into the new language, and the old language is deleted at the end. That kind of total move is the situation the Claude Code Migration Kit, in the GitHub repository anthropics/code-migration-kit-with-claude-code, is meant for. Its README gives this as the test for deciding whether to use the kit.